Triggering a job on the dbt platform, querying a metric from dbt's semantic layer, and browsing a project's models, sources and lineage are all tasks that can be done from Claude. The tool that makes them available is the dbt plugin, which the Claude marketplace lists at claude.com/marketplace/plugins/dbt under the description "Explore, query, and build with dbt projects."